Phase 3 of `/plugin-dev:create-plugin`, the plugin-dev workflow for creating Claude Code plugins, lists design points that Claude should settle for skills and agents. For a skill, the points are what triggers it, what knowledge it provides and how detailed it is. User-invoked skills add three more: the arguments, the tools, and whether the skill is interactive or automated. For an agent, the points are whether it triggers proactively or reactively, which tools it needs, and its output format.